Finding out who attested to a security control in claude.ai can remain possible after that person's account is deleted. The attestation on the Security posture page no longer carries the account: its fields are stored without it, and its written comment is stored too. A different record, though, can name who attested, and account deletion leaves it in place. That record belongs to the Activity Feed.